**Handling many Zoom Contact Center user profiles at once**

Creating user profiles in a batch in Zoom Contact Center requires the `/batch` suffix, since POST on plain `/contact_center/users` creates a single profile:

```
POST /contact_center/users/batch
```

That request is `BatchCreateUsers`. Updating or deleting profiles in a batch needs no suffix. A PATCH sent to `/contact_center/users` performs the batch update, known as `BatchUpdateUsers`, while a DELETE sent there performs the batch delete, known as `batchDeleteUsers`.